Diego runs a community theatre's wiki on Confluence Cloud. Before the new season he has three chores to script: check how the production area is configured, change how it looks, and limit who can edit the rehearsal schedule page.

Each chore has its own v1 REST endpoint, listed in the endpoint reference of the confluence-api skill from Anthropic's claude-tag-plugins repository:

```
GET/PUT         /rest/api/space/{key}/settings
GET/PUT/DELETE  /rest/api/space/{key}/theme
GET/PUT         /rest/api/content/{id}/restriction
```

The first reads and updates space settings, `routeOverrideEnabled` among them. The second handles the space theme and is the only one of the three listed with DELETE. The third handles page-level view and edit restrictions. Diego notes the difference in addressing: the two space calls take the space's string key, such as `ENG`, while the restriction call takes the page's ID.